A clinical professor who runs a consumer protection clinic sees her students rewriting the same case news again and again for different readers. While looking through the legal-clinic plugin in Anthropic's anthropics/claude-for-legal repository, she wonders why a whole skill is devoted to progress updates.

The `status` skill states its own reason: "Clinics generate enormous numbers of status updates — to clients, to professors, to co-counsel, to courts." It adds that these involve the same case and the same facts yet amount to completely different documents. The skill's answer is to take the case notes and produce the right summary for the right reader. A student names the audience as `client`, `internal` or `court`, for example with `/legal-clinic:status internal`, and receives a draft shaped for that reader.